# Code review: moving a Message Batch call to Google Cloud (Anthropic managed)

**Change under review.** A shell script creates a Message Batch, a set of Messages API requests submitted together, on the Claude API. The author is porting it to Google Cloud (Anthropic managed) and has swapped only the hostname:

```bash
curl https://claude.googleapis.com/v1/messages/batches \
    -H 'Content-Type: application/json' \
    -H 'anthropic-version: 2026-10-21' \
    -H "Authorization: Bearer $ANTHROPIC_API_KEY" \
    -d "$BODY"
```

**Comment 1: the path is incomplete.** On this platform the POST goes to a path that names the project, the `global` location and the workspace ID, followed by `/invoke/v1/messages/batches`.

**Comment 2: the bearer token is the wrong kind.** Google Cloud (Anthropic managed) authenticates with a Google access token, which `gcloud auth application-default print-access-token` prints. Replace the Anthropic API key with it.

**Comment 3: leave the body and version header alone.** Across Anthropic's examples for the Claude API, Claude Platform on AWS and Google Cloud (Anthropic managed), the request body is identical, the model is `claude-opus-5-5` and the version header is `anthropic-version: 2026-10-21`. The differences are limited to the URL, the authentication and how the workspace is specified.

**Revised version:**

```bash
curl https://claude.googleapis.com/v1/projects/$ANTHROPIC_GOOGLE_CLOUD_PROJECT/locations/global/workspaces/$ANTHROPIC_GOOGLE_CLOUD_WORKSPACE_ID/invoke/v1/messages/batches \
    -H 'Content-Type: application/json' \
    -H 'anthropic-version: 2026-10-21' \
    -H "Authorization: Bearer $(gcloud auth application-default print-access-token)" \
    -d '{"requests": [{"custom_id": "my-custom-id-1", "params": {"max_tokens": 1024, "messages": [{"content": "Hello, world", "role": "user"}], "model": "claude-opus-5-5"}}]}'
```

The workspace ID now comes from `$ANTHROPIC_GOOGLE_CLOUD_WORKSPACE_ID` in the path, and the project from `$ANTHROPIC_GOOGLE_CLOUD_PROJECT`. Both variables need values before the script runs.